Dmitri runs Claude Code on Microsoft Foundry for a game studio's build tools. Streams that pause for more than five minutes get dropped. He switched off one timer, and the drops continued at the same mark.

The timer he disabled is the body idle timeout, which aborts after 5 minutes with no bytes. `API_FORCE_IDLE_TIMEOUT=0` turns it off, and `API_FORCE_IDLE_TIMEOUT=1` turns it on for every provider, including the direct Anthropic API, where it doesn't run by default.

Claude Code's streaming watchdogs run independently of that variable. The event-level watchdog covers every provider and aborts after 300 seconds by default when no response events parse, so it still ends Dmitri's stream. To allow a longer pause, he also has to raise or disable the watchdogs:

```bash
export API_FORCE_IDLE_TIMEOUT=0
export CLAUDE_STREAM_IDLE_TIMEOUT_MS=900000
```

The second line gives the watchdogs 15 minutes.